`$.prompt.media` and `$.session.identity()` are two APIs that Claude Code 2.1.299 added for mods (extensions that hook into Claude Code) installed by managed settings. `$.prompt.media` lets a `prompt.submit` hook read the bytes of an image or document attached to the prompt. `$.session.identity()` reports how the session is signed in. It also gives the session's organization and email, but only when the managed `forceLoginOrgUUID` setting lists that organization.